Fatima freelances for a museum and often needs a day to get decisions from its staff. She wants to know whether her coding assistant will press on into design while those decisions are still open.

With the Feature Development Plugin from Anthropic's `claude-plugins-official` repository, Phase 3 of the `/feature-dev` workflow presents all clarifying questions in an organized list and waits for the user's answers before proceeding. The README marks the phase as critical: it "ensures nothing is ambiguous before design begins." Its example begins like this:

```
Before designing the architecture, I need to clarify:

1. OAuth provider: Which OAuth providers? (Google, GitHub, custom?)
2. User data: Store OAuth tokens or just user profile?
3. Existing auth: Replace current auth or add alongside?
```

Since the questions arrive together, Fatima can take the whole list to the museum staff.